Chainguard applies a reproducibility step to the vulnerabilities that Mythos finds with its harness. Every finding is replayed in a fresh, isolated environment until it lands every time. In its Claude Marketplace listing, Chainguard files this under "Reproducible findings" and claims that the replay process eliminates false positives, which are reported vulnerabilities that turn out not to be real, along with security noise.